A gardening app lets users ask when to plant garlic in their region. Claude searches the web, then returns a small JSON card for the app to display. Some cards come out wrong because the code grabs the first piece of text in the response.

The request combines JSON outputs, set with `output_config.format`, and a server tool, here web search. On the Claude API, such a response can contain several `text` blocks. An earlier one can hold text that Claude wrote around the tool call, or even JSON, so successful parsing doesn't prove it is the answer. The JSON to use sits in the last `text` block.

The app should collect the content blocks whose type is `text`, take the final one, and parse that. Developers using the Python or TypeScript SDK should call `client.messages.create()` here, because the parse helpers read the first `text` block.